**Which DevTools tab should I use when debugging MCP in Claude Desktop?**

*Got Chrome DevTools open inside Claude Desktop (enabled through `allowDevTools` in `developer_settings.json`). There are a lot of panels. I want to see errors from the client, what's in the messages, and how long connections take for my Model Context Protocol (MCP) setup.*

Two panels cover those needs. The **Console** panel is where you inspect client-side errors in Claude Desktop. The **Network** panel handles your other two questions: use it to look at message payloads and at connection timing.

So if you suspect an error in the client, begin with Console. If you want to see what was sent or how a connection was timed, switch to Network.